Keeping sensitive data out of an AI agent's responses starts with pattern scans for personally identifiable information, credentials and sensitive business data, followed by blocking or redaction and a log of each filtering event. A deeper step examines what an output means before it is delivered, looking for attempts to encode sensitive data and for content that might enable social engineering. In Anthropic's guide "Zero Trust for AI agents", the pattern scanning is the Foundation tier of output filtering and the semantic analysis is the Enterprise tier.